**Logging churn for linked customers**

*I want a date and a cause in our logs for each customer who is no longer linked through Claude Platform OAuth. Where does that data live?*

Both come back in the `GET /v1/user_profiles/{id}` response when the customer's user profile has `connection_status.type` of `disconnected`. The `last_revoked_at` field gives the time that the last connection ended, and `last_revoked_reason.type` gives the cause.

Two causes are documented. `revoked_by_admin` means that a member of the customer's organization with the Admin or Billing role unlinked your app. `revoked_by_app_owner` means that your organization or your back end unlinked the customer. These are only examples, so log whatever string arrives and don't reject unfamiliar ones. The feature is in beta.